**Tool Use: Extending Claude Beyond Its Training Data**

Claude, on its own, answers from one store of knowledge: the data it was trained on. Current events, real-time data and external systems are all out of its reach by default. An application that calls Claude, for example through Google Cloud's Vertex AI, therefore cannot expect answers based on live conditions unless it does something extra.

Tool use is the feature that removes this limit. It gives Claude a structured way to ask for fresh information and to receive that information from the application. With tools in place, Claude can draw on the outside world, and its capabilities extend past whatever it learned in training.

The exchange is a back-and-forth between the application and Claude, and it has four stages:

1. **Initial request**, in which the application sends the question along with instructions for getting extra data.
2. **Tool request**, in which Claude asks for the data it is missing.
3. **Data retrieval**, in which the application's server fetches that data.
4. **Final response**, in which Claude answers using the question and the data together.

The application and Claude alternate turns. Claude supplies the reasoning about what is needed and writes the answer, while the application supplies the access to outside sources.

This arrangement changes what kind of component Claude is inside a product. Without tools it acts as a static knowledge base. With tools it acts as a dynamic assistant that works with live data and external systems, which makes tool use the right foundation for applications that need AI reasoning and current information at the same time.